A Claude user who wants to fax a document with an attachment, find out its delivery status and then look at the faxes that have arrived can do each step without switching apps. These tasks are handled through natural conversation with Claude itself. The capability comes from Fax.Plus, a cloud-based fax plugin that is listed in the Claude marketplace.